**Handling draft feedback through Claude**

When a team discusses social media drafts in comments, three actions come up: adding a comment, replying to one, and resolving one. A user can ask Claude to carry out each of these on drafts of tweets, threads, and posts. This collaboration feature is one of the capabilities named on Claude's marketplace for the Typefully integration, a social media scheduler.